A developer making a coding-interview practice site drafted a long startup script for the agent's sandbox. It installs a language runtime, a database and assorted shell utilities from scratch at the start of every run.

Some of that script may be unnecessary. Cloud sandboxes in Claude Managed Agents (beta), the Linux containers where sessions run, include common language runtimes, databases and command-line tools preinstalled. The Cloud sandbox reference has the full list, so the developer should compare the script with it and drop whatever is already there.

For anything missing, the environment, which defines the sandbox configuration, has a `packages` field. It installs packages before the agent uses the sandbox, through apt, cargo, gem, go, npm or pip. An environment with `limited` networking that specifies `packages` must also set `allow_package_managers` to `true`, or the API rejects the request with a 400 error.